**Which spending control fits which Claude product?**

An engineer scoping a research assistant needs to keep its cost bounded and has not yet picked where to build it. If the choice is Claude Managed Agents, the control to reach for is a session budget, whose amount is given in cents ("500" is $5). The advisory token countdown known as a task budget cannot be set there, and Claude Code and Cowork lack it as well. That countdown, `task_budget`, is a beta feature for loops that call the Messages API on a supported model such as Claude Opus 5.6.